The Mapbox connector is an entry in the Claude marketplace, published at claude.com/marketplace/plugins/mapbox-mcp. It connects Claude to the location infrastructure that Mapbox provides. The tagline on the listing reads: "Location infrastructure for AI. Build maps, dashboards, and apps with live location data." The page also carries an "Add to Claude" link for adding the connector.